**Q: Host-managed Claude Code on Bedrock: analytics get switched off automatically, correct?**

That describes the older behavior. Claude Code 2.1.126 (May 1, 2026) changed it: host-managed deployments, meaning those that use the `CLAUDE_CODE_PROVIDER_MANAGED_BY_HOST` environment variable, stopped automatically disabling analytics. The change covered three providers: Bedrock, Vertex and Foundry.

The scope is specific. The release described the change for deployments using `CLAUDE_CODE_PROVIDER_MANAGED_BY_HOST`, so check whether your setup uses that variable. If it does and you run 2.1.126 or later, being on Bedrock is no longer a reason to assume that analytics are off. The command `claude --version` shows which version is installed.